**Why do Claude's batches of desktop actions so often end in a screenshot?**

*I'm logging tool calls from `computer_toolset_20260801` and keep seeing click, type, screenshot. Is that last call expected?*

Yes, that pattern is normal. With the computer use tool, one response can hold several `tool_use` blocks that your application runs in order, which is called a batch action. Models that use the toolset, such as Claude Opus 5.6 (`claude-opus-5-6`), typically put `screenshot` last so they can see what the earlier actions did before choosing the next move. After clicking a search box and typing a query, for example, the closing image shows whether the text landed in the right place. This ordering is typical and not guaranteed, so your code should also handle batches that finish on another action.